Marcus, a site reliability engineer, wants to try a different Claude model on one migration task in his terminal. His plan was to edit his shell config, do the work, and undo the edit afterwards.

Claude Code's `--model` flag does this with no config edits, because it changes the model for the current session only. He opens a fresh terminal session and starts Claude Code with the flag followed by the model ID. For Opus 5.5:

```bash
claude --model claude-opus-5-5
```

For Haiku 4.5, whose ID includes a date:

```bash
claude --model claude-haiku-4-5-20251001
```

The flag applies to terminal sessions of Claude Code. Someone working in the "Code" tab of Claude Desktop uses the `/model` command instead, and a lasting terminal default is set with the `ANTHROPIC_MODEL` environment variable.